Wedding planners using a seating-chart assistant wait in silence whenever it starts a long layout calculation. The developer wants it to keep discussing guest lists meanwhile, and he wonders whether moving to another cloud would spare him from opting in to a pre-release feature.

What fits is async tools in Claude Managed Agents, which let the agent keep working and respond to messages while its tool calls run. Changing clouds does not remove the opt-in. The feature has Beta status on the Claude API, on Claude Platform on AWS, and on Claude Models on Google Cloud (Anthropic managed), so requests need the beta header `managed-agents-2026-04-01` wherever they go.

He sends that header and turns the feature on when he creates the session:

```json
{"async_tools": {"type": "enabled"}}
```

The setting applies to that one session and works on select models only, such as Claude Sonnet 5.5.